**One of my items was sold out for a stretch, so its sales show as nothing for those days. Will restock read that as nobody wanting it?**

It is told not to. The `restock` skill in Anthropic's Small Business plugin applies a rule from `inventory-planner`, the skill that handles the reorder math: an out-of-stock period is not zero demand. The skill calls it suppressed demand, so days with an empty shelf are not taken as evidence that the item has no buyers. The stated reason is that counting such a period as zero demand "under-orders the item forever." This is one of two `inventory-planner` rules that `restock` names explicitly in its chain.